**Q: I'm new to teaching and nervous about running a group activity. If I plan one with AI, what should I tell it, and what should I end up with?**

For an interactive in-class exercise, Claude Academy's AI Fluency for Educators course suggests describing your classroom setup, typical class size, available time and learning goals, plus the interactions that work well with your students.

Work through logistics together, such as how students form groups and share results. Ask the AI to help anticipate different student responses. You should come away with clear instructions, timing and facilitation notes for yourself, having considered what happens if the activity runs too fast or too slow.

Finish by testing the instructions for clarity, considering accessibility and different learning styles, and planning for contingencies.